While a Model Context Protocol (MCP) server is first being written, the work is to build its core functionality, place logging points, and run basic tests with the interactive testing UI called MCP Inspector. That stage is initial development. The server then moves into the MCP client it is meant for, where you watch the logs and check how errors are handled. This second stage of the development cycle is integration testing.